The maintainer of a game studio's shared repository committed a rule telling Claude Code to hold messages from other sessions. One teammate reports that messages still reach Claude on his machine, and she wants to know why.

The rule is `crossSessionInbound` in `.claude/settings.json`, the shared project file. A stricter value there, such as `hold`, applies unless one of three sources sets the same key:

* the `--settings` flag
* managed settings, other than the user-writable Windows HKCU registry
* a `.claude/settings.local.json` that git doesn't track

The third has a further effect: when the untracked local file sets `accept`, Claude Code ignores the key in both project files. She should have the teammate check these three places. This behavior dates from v2.1.361; earlier versions let no other source loosen a `hold` or `refuse` in the shared file.